Two similarly named folders sit in the bucket of a crowdfunding site, and its engineer asks the vendor of its Claude-based campaign helper whether Anthropic's role can alter both.

It can alter only one. The site holds its own bucket under Enterprise Frontier Safeguards (EFS) on Claude Platform, and the EFS Amazon S3 Terraform setup file treats the prefixes differently for the review role. With any source identity other than `anthropic-efs-review-removal`, the role may:

- write to `review-cases/*`, using SSE-KMS with the bucket's key;
- read `review-cases/*` and `review-responses/*` with `s3:GetObject`;
- list both prefixes with `s3:ListBucket`.

No statement in the policy lets the review role write or delete under `review-responses/*`, so that prefix is read-and-list only for it. The vendor can point to the copy published for review; the site itself runs nothing but the **Connect storage** dialog box's file.